Hundreds of talk proposals land on a conference organizer's desk, each independent of the others. The developer's workaround is a script that asks a strong Claude model for a plan, loops over a cheaper model by hand, and pastes the results back for a summary.

That shape is the orchestrator strategy, in which a frontier model fans subtasks out to lower-cost worker models. The frontier model plans, dispatches, and synthesizes, and the workers do the bulk. To build it, use multiagent orchestration in Claude Managed Agents: configure an orchestrator agent and the subagents it can call, and give each agent its own model.

Measure before committing. In Anthropic's tests, delegation came out ahead only for routine work with a long cost tail and for work larger than one context window.